**Questions and answers on the frontend-design skill**

*What role does the skill give Claude?*
The frontend-design skill, published in anthropics/claude-plugins-official, casts Claude as design lead at a studio whose reputation rests on distinct visual identities. Its client has rejected cliché or templated proposals and is paying for a point of view, so palette, typography and layout should be opinionated and specific to the brief. Aesthetic risk is taken if justified.

*Why does it single out #D97757?*
That hex value is Anthropic's own Claude-interaction accent. According to the skill, AI-generated pages often pair a terracotta or warm-clay accent near it with a cream background near #F4F1EA and a high-contrast serif display, so on a user's brief it reads as a tell.

*Which other overall looks does it flag?*
One is a near-black background carrying a single bright acid-green or vermilion accent. Another is a broadsheet-style layout of dense newspaper-like columns, hairline rules and zero border-radius. Like the cream look, they are legitimate for some briefs, and a brief that asks for one is followed.

*What is "template chrome"?*
It is the skill's term for small details that appear whatever the subject. Link and button text gets a '→' appended. Small data labels are set in monospace. Tinted near-black (#0B0B0B, #111) replaces black. Labels take the form 'WORD — fragment' with a spaced em dash, meta strings are joined with middle dots as in 'A · B · C', and a tracked-out ALL-CAPS eyebrow label sits above every heading.

*Does it say anything about the code itself?*
It cautions that CSS selector specificities need careful structuring. Generating classes that cancel each other out is easy, especially with selectors like `.section` and `.cta`, and the problem often shows up in padding and margin between sections.